**Finding an Actor and reading its details**

Apify's Claude marketplace listing speaks of thousands of tools, called Actors, for extracting data from websites. Locating one of them and looking up its details are covered by four tools in the Apify plugin for Claude. For finding Actors, the plugin has `search-actors` and `search-actors-widget`. For getting an Actor's details, it has `fetch-actor-details` and `fetch-actor-details-widget`.